What happens in Ruby when the Claude API doesn't answer within the allowed time? With default settings, the Anthropic Ruby SDK sends the timed-out request again. A developer who wants a single attempt can turn retries off by setting `max_retries` to 0 (the default is 2). The exception to rescue for a timeout is `Anthropic::Errors::APITimeoutError`.

```ruby
anthropic = Anthropic::Client.new(timeout: 20, max_retries: 0)

begin
  anthropic.messages.create(
    max_tokens: 1024,
    messages: [{role: "user", content: "Translate 'good morning' into French."}],
    model: Anthropic::Model::CLAUDE_OPUS_5_6
  )
rescue Anthropic::Errors::APITimeoutError
  puts("Timed out")
end
```